**Q: What's the safe way to collect block types from a `BetaMessageParam` in the Claude TypeScript SDK v1? And is `BetaMessageParam["content"]` a good type for my user-turn helper?**

Ask whether the content is an array, not whether it is a string. In `@anthropic-ai/sdk` v1, a beta system message may omit `content`, so "not a string" no longer means "a list of blocks": the value may be `undefined`.

```typescript
// Before
const types =
  typeof message.content === "string" ? [] : message.content.map((block) => block.type);

// After
const types = Array.isArray(message.content) ? message.content.map((block) => block.type) : [];
```

For your helper, avoid the indexed type, because `BetaMessageParam["content"]` includes `undefined` as well. `BetaMessageContentParam` is the type meant for the content of a user or assistant message.